An `errored` result is what a batch request to Claude Sonnet 5.6 receives when its `max_tokens` value is greater than 128,000. The failure shows up per request and not when the batch is submitted: the Claude API still creates the batch, then marks each over-limit request as `errored`. Sending the extended batch output beta header, `output-300k-2026-03-24`, does not prevent this outcome on Claude Sonnet 5.6.